A language-learning app offers a dropdown with a quick grammar hint at one end and a thorough essay critique at the other. Its developer, who calls the Claude API from C#, has been faking the difference by adding "be brief" or "think very hard" to the prompt, and wants a real dial for spending against quality.

The effort parameter provides that dial. The Claude C# SDK defines four values: `Effort.Low`, `Effort.Medium`, `Effort.High` and `Effort.Max`. The chosen value is set inside `OutputConfig`, never at the top level of the request. For cost-quality control, effort is combined with adaptive thinking, which is set through `ThinkingConfigAdaptive`.

Inside the request parameters, a grammar hint could use:

```csharp
Thinking = new ThinkingConfigAdaptive(),
OutputConfig = new OutputConfig { Effort = Effort.Low },
```

The essay critique keeps the same `Thinking` line and swaps in `Effort.High` or `Effort.Max`.